**Presenting an access token to an MCP server**

At the end of the Model Context Protocol (MCP) OAuth 2.1 flow, which applies to HTTP-based transports, the client repeats its MCP request with the access token, and the server validates that token before responding. A token sent this way appears in a header of the form `Authorization: Bearer <token>`. MCP authorization relies on RFC 6750, titled Bearer Token Usage, for how bearer tokens are used. Servers should remove `Authorization` headers and tokens from their logs.